**Q: In my multiagent setup on Amazon Bedrock, one roster agent has `bash` enabled and the session's agent doesn't. The roster agent should still get the list of sandbox skills, right?**

It won't. In Claude Managed Agents on Amazon Bedrock, the model gets a list of the sandbox skills (the skills in a folder provided for the session's sandbox) only if the session's agent has the `bash` tool enabled. Only the `bash` settings on the session's agent count, and those settings apply to every agent in that agent's `multiagent` roster. A roster agent's own `bash` setting has no bearing on the list. To meet the condition, enable `bash` on the session's agent. Without the list, the model receives only the folder's path.